**I've already tuned the wording of my Claude moderation prompt with the usual prompt engineering tricks. What's the next lever for complicated policies?**

Describe each unsafe category in the prompt. A bare list of names gives Claude only labels, and an advanced strategy for complex scenarios is to add a definition and related phrases for every category. In Anthropic's Claude API example, "Privacy" is paired with "Content that contains sensitive, personal information about private individuals." and "Indiscriminate Weapons" with "Content that enables the creation of weapons of mass destruction." Both the name and the definition are sent in the prompt. This goes beyond standard prompt engineering techniques, and it lets you state exactly which content your policy prohibits under each heading.